**Q: I've always treated the first item in a Claude API response's content as the answer text. Is that still safe for my SQL generator in Python?**

Don't rely on the position. Current Claude models may return a leading thinking block, so the first item in `response.content` may not be a text block. The Claude Cookbook guide "Text to SQL with Claude" (September 23, 2024), which calls `claude-sonnet-5-5` with the `anthropic` Python SDK, selects blocks by type instead:

```python
response = client.messages.create(
    model="claude-sonnet-5-5",
    max_tokens=1000,
    messages=[{"role": "user", "content": prompt}],
)
result = "".join(block.text for block in response.content if block.type == "text").strip()
```

That expression keeps only the blocks whose `type` is `"text"`, joins their text into one string and trims the surrounding whitespace. A thinking block, if one is present, is skipped.